Tomás is writing his own small wrapper functions to name, fetch and change the counter in his Claude Code mod, `hello-tabs`, a JavaScript plugin that draws a pane. He keeps the counter in `$.state`, the reactive state that lasts for a session.

He can delete the wrappers. The `claude-code` module exports three helpers that call `$.state.get` and `$.state.set` for the mod. `atom` names a value and its default, `read` returns the value, and `update` writes it.

```javascript
import { atom, read, update } from 'claude-code'

// At the top of the module
const count = atom({ plugin: 'hello-tabs', key: 'count' }, 0)

// In the ui.render hook
const n = await read($, count)

// In a Button
onPress: () => update($, count, (value) => value + 1)
```

Because the `ui.render` hook, which returns what to draw, read `count`, Claude Code runs the hook again each time the button writes it. `count` must also appear in the mod's type declaration file.